**The smallest model with the longest tail**

Picking the smallest Claude model does not guarantee short worst-case waits on the Claude API. At the 90th percentile of task time (p90), Sonnet 5.5 at low effort took 7.9s and Opus 5.5 at medium took 11.8s in a Claude Cookbook eval published November 2, 2026. A third setting took 15.7s, trailing Opus by 3.9 seconds and Sonnet by 7.8, although it outscored that Sonnet setting by 2.2 accuracy points. The setting was Haiku 5.5 at high effort.